The template check in the Claude for Manufacturing breakdown-diagnosis skill groups technicians' close-out notes by exact text. When the same text appears on assets of different makes, the skill treats it as a template: a default the technician clicked, not an observation about this machine. Such text is still shown, under the label "same text on N assets — not specific to this machine", and it may be mentioned as a fleet-wide pattern. It is never cited as this machine's evidence for any candidate cause.